**Platform-stated details about an end customer**

What a platform says about the end customer behind a Claude API user profile is the platform's own statement, with no verification by Anthropic. A caller reading these details will find no field missing. A field for which the platform has not yet given a value still appears, and it reads `null`. The object that carries these unverified details about the entity the profile represents is `UserProfileExternalUserDetails`.